**I'm on the network team at a Claude Enterprise customer. A sister business unit has its own Claude Enterprise organization and offered to share the key they use for IP allowlist automation. Will that work for ours?**

It won't. The IP allowlist endpoints of the Admin API (beta) are reached in Claude Enterprise with an Enterprise Admin API key, and such a key reaches only the list of the organization in which it was created. Their key sees their list and not yours. The person to ask is your organization's primary owner, who creates the key in claude.ai, inside the organization whose allowlist you want to manage. The key also needs a suitable scope: `read:ip_allowlist`, `write:ip_allowlist` or `read:org_audit`.